**Worked example: replacing the wrong spreadsheet in an open Managed Agents session (Java)**

An analyst attached `sales_draft.csv` to a running Claude Managed Agents session (beta), then noticed that `sales_final.csv` was the one intended. The Anthropic Java SDK can make the swap on the open `session`.

The original attachment was made in two steps. The upload produced a file ID, and the add call produced a resource, which is the session's record of the attached file:

```java
var draft = client.beta().files().upload(FileUploadParams.builder()
    .file(Path.of("sales_draft.csv"))
    .build());

var draftResource = client.beta().sessions().resources().add(session.id(), ResourceAddParams.builder()
    .betaManagedAgentsFileResourceParams(BetaManagedAgentsFileResourceParams.builder()
        .fileId(draft.id())
        .build())
    .build());
System.out.println(draftResource.id()); // "sesrsc_01ABC..."
```

Keeping the return value of `add` pays off here. The resource carries its own ID with the `sesrsc_` prefix, and detaching needs that ID instead of `draft.id()`. It goes first, and the session is identified within `ResourceDeleteParams`:

```java
client.beta().sessions().resources().delete(draftResource.id(), ResourceDeleteParams.builder()
    .sessionId(session.id())
    .build());
```

The corrected file then follows the same path as the first one, an upload and an add:

```java
var corrected = client.beta().files().upload(FileUploadParams.builder()
    .file(Path.of("sales_final.csv"))
    .build());

var correctedResource = client.beta().sessions().resources().add(session.id(), ResourceAddParams.builder()
    .betaManagedAgentsFileResourceParams(BetaManagedAgentsFileResourceParams.builder()
        .fileId(corrected.id())
        .build())
    .build());
```

The imports come from three packages. `FileUploadParams` is in `com.anthropic.models.beta.files`, `BetaManagedAgentsFileResourceParams` is in `com.anthropic.models.beta.sessions`, and both `ResourceAddParams` and `ResourceDeleteParams` are in `com.anthropic.models.beta.sessions.resources`.